Bash mode in Claude Code, entered with `!`, changed twice in June 2026. Live file path autocomplete came with 2.1.193 on June 25. Three days earlier, 2.1.186 (June 22) had made Claude reply to a `!` command's output automatically, where the output used to serve as context only. Users who prefer that earlier context-only behavior can keep it with this line in settings.json:

```json
"respondToBashCommands": false
```